**Q: After I update a Slack workspace's Claude Tag settings through the API, do I just get an empty success response back?**

You get an object back. The Claude API's beta Update Slack Workspace endpoint (`POST /v1/organizations/claude_tag/slack_workspaces/{id}`) returns a `BetaClaudeTagSlackWorkspace`. That type represents a Slack workspace the organization has connected, in either of two ways: the workspace itself, or through its Slack Enterprise Grid. The object carries the settings the workspace stores or, with `include_inherited`, the settings that apply in it. The distinction matters because a workspace can inherit a setting instead of storing it, which is what happens after you clear a setting by sending it as null.